# Four mistaken assumptions about MCP tunnel certificates

These corrections apply to Claude Enterprise MCP tunnels, where the proxy in the tunnel stack needs a server certificate from a certificate authority (CA) that the tunnel trusts.

**"'Your own CA' means the CA that our company already runs."** It means a CA that you create for one tunnel. The option puts the CA key where it can be read by anyone with access to the namespace's Secrets (Kubernetes) or to `data/` (Docker Compose). A company CA must never be used there.

**"With 'Your own server certificate' the CA key stays outside, so a shared CA is safe."** A different risk applies. If the holder of a connect token can get your CA to issue a certificate for your tunnel domain, that person can pose as your proxy. Create a self-signed root in your certificate system, dedicate it to the tunnel, meet all the CA certificate requirements, and save the certificate as `ca.crt`.

**"Every option uses the same Kubernetes Secret."** Each has its own name and contents, all in the install's namespace (`mcp-tunnel` unless you chose another install name):

* The setup token option uses `tunnel-setup`, with the key `setup-token`.
* "Your own CA" uses `tunnel-ca`, with `ca.crt` and `ca.key`.
* "Your own server certificate" uses `tunnel-tls`, with `tls.crt` and `tls.key`.

**"The chart's deployment steps are a finished security configuration."** They produce a reference deployment. The work of matching it to your organization's security requirements stays with you.